**When a guard hook crashes and the tool call continues**

Suppose a callback registered for `PreToolUse`, the event that fires before a tool call, raises an exception in a Claude Agent SDK app. By default the crash is not a block, and the call moves on to the normal permission flow. Most hook events treat a thrown error or invalid output this way and let the action proceed. The app learns about the failure from a warning: an `SDKInformationalMessage` tagged `hook_callback_failed`. In the Python SDK, that tag is found in `SystemMessage.data`.